**Marked, declined, or deleted: no EFS event follows**

A platform marks a customer for Enterprise Frontier Safeguards (EFS) on Claude Platform, the status turns `pending`, and the webhook endpoint receives nothing. Later Anthropic declines that user profile, which never had EFS approval, and again nothing comes. Deleting a user profile is equally quiet. None of this points to a broken subscription, because these changes send no event and require a scheduled check instead. The event that stays absent in all three situations is `user_profile.program_status_updated`, which otherwise tells a platform that a customer's EFS status might have changed.